**`mcp_server_git` needs a valid repository path**

`mcp_server_git`, the Git server for MCP (Model Context Protocol), requires the path of a valid Git repository. Python's `os.getcwd()` is not a safe source for that path, since it may return a subdirectory. The observability agent example in the Claude Cookbook, written with the Claude Agent SDK for Python, asks Git for the actual root instead:

```python
import shutil
import subprocess

git_executable = shutil.which("git")
if git_executable is None:
    raise RuntimeError("Git executable not found in PATH")

git_repo_root = subprocess.run(
    [git_executable, "rev-parse", "--show-toplevel"],
    capture_output=True,
    text=True,
    check=True,
).stdout.strip()
```

The resulting `git_repo_root` is passed to the server after the `--repository` argument.